**A teammate asked whether she loses the ability to add her own connectors once I provision apps for everyone in Claude. Does she?**

She keeps it. Enterprise-managed auth, available on Team and Enterprise plans, handles the connectors that you as an admin enable for the organization, so members get those automatically instead of authenticating each one. Personal connectors sit on top of that set, and individual members can still connect additional services for their own use. Separately, you can require that a given connector only ever connects through managed authorization, which keeps personal accounts out of that work tool.